A chain of car washes runs a small scheduling bot that drafts staff rotas. The IT lead already manages the bot as a service application in Okta, next to the company's other automated tools. Now the bot needs to call Claude, and the developer wonders whether the identity it has in Okta can count for anything at the Claude API.

It can. Workload Identity Federation (WIF) authenticates workloads to the Claude API with short-lived identity tokens from your own identity provider, and Okta is one of the providers it covers. With WIF, Okta service application identities are federated to the Claude API, so the bot authenticates as the Okta service application it already is.

The setup uses three WIF concepts: service accounts, federation issuers and federation rules. The guide "Use WIF with Okta" covers the Okta steps, and the WIF reference lists environment variables, validation rules and errors.